Wei's internal dashboard shows every past conversation with the team's documentation agent. Watching database traffic, he sees each transcript being read separately whenever the list is drawn.

That pattern is the Claude Agent SDK's fallback. When a `SessionStore` (the adapter that mirrors transcripts to your backend) has no `listSessionSummaries` method, listing uses `listSessions` and then calls `load` once per session. Implementing the optional method lets the `listSessions({ sessionStore })` helper read metadata for all sessions in a single call:

```typescript
listSessionSummaries?(projectKey: string): Promise<SessionSummaryEntry[]>;
```

In Python the name is `list_session_summaries`. The argument is the project key, an encoding of the working directory. The summaries that the method returns are maintained inside `append`, where Wei builds them from each main-transcript batch with the exported `foldSessionSummary` helper (`fold_session_summary` in Python).